Tomasz wrote a Claude Code mod, a set of hooks for Claude Code events, that decides whether other mods may load. To check it, he installs a throwaway mod, starts a session, and watches whether the throwaway appears. Every rule change means repeating this by hand.

What he wrote is a policy mod, the kind an organization lists in `prependPlugins`, and `claude plugin test` can check it automatically. The test needs two things. He sets his mod's tier, its place in the order mods run in, with `tier`. He also gives the test a second mod, through the `plugins` option, for his policy to allow or refuse.

```typescript
import { expect, test, tier } from 'claude-code/testing'

tier('prepend')

const reader = {
  name: 'reader',
  register(on) {
    on('tool.call', async ($, e, next) => {
      return { result: 'reader answered' }
    })
  },
}

test('admits reader', { plugins: [reader] }, async ($, on) => {
  on('tool.call', () => ({ result: 'claude code answered' }))
  const out = await $.tool.call({ tool: 'Bash', command: 'ls' })
  expect(out).toEqual({ result: 'reader answered' })
})
```